A developer building a price-monitoring agent for a furniture retailer added a list of reachable websites to the settings file, restarted, and found that the self-hosted Claude Managed Agents server no longer starts. The file had `egress.allowed_hostnames` and nothing else under `egress`.

The missing switch is `egress.gateway_enabled` (`CMA_EGRESS__GATEWAY_ENABLED`), which defaults to `false`. When it is `true`, the server works with the egress gateway, through which sandboxes reach allowed public hosts, and it accepts vault credentials of type `environment_variable`. If any other `egress.*` setting is present without `egress.gateway_enabled: true`, the server doesn't start.

There are two fixes. Remove the other `egress` settings, or enable the gateway along with its required settings: `egress.gateway_key_file`, `egress.ca_cert_file`, and `egress.gateway_proxy_address`. On Docker Compose, check afterward that `docker compose ps cma-server` shows `healthy`, because a restart succeeds even when the server can't start.